Someone who joins an MCP working group, attends an MCP meeting or takes part in an MCP interest group may share that forum with competing companies. Those settings, along with every other Model Context Protocol project forum in which competitors could be present, fall under one set of rules: the MCP Antitrust Policy, whose effective date is September 29, 2025.